Aiko is finishing a hosted library-search service for Claude and reaches an edge case: a client might announce a revision of the protocol that her code doesn't support. She is unsure whether to carry on anyway or refuse the request.

The deployment checklist for remote streamable-HTTP MCP servers, found in the `build-mcp-server` skill of Anthropic's `mcp-server-dev` plugin, settles it. The server should honor the `MCP-Protocol-Version` header, the HTTP header that carries the protocol version, and return HTTP 400 for unsupported versions.

In practice, Aiko's server reads `MCP-Protocol-Version` on incoming requests. When the value is a version it supports, it handles the request. When the value is unsupported, it answers with status 400. She ticks the item off alongside the checklist's neighboring header check, validating `Origin` on `/mcp`.